**Q: As far as I can tell, the plugin-settings skill is documentation only, so I'd have to write my own tool to check a settings file. True?**

That's mistaken. The plugin-settings skill in the plugin-dev toolkit (anthropics/claude-plugins-official) has a `scripts/` directory with two development tools for Claude Code plugin authors.

One is `validate-settings.sh`, which validates the structure of a settings file. The other is `parse-frontmatter.sh`, which extracts frontmatter fields. Frontmatter is the YAML block between the `---` markers at the top of a `.claude/plugin-name.local.md` file, where a plugin keeps structured values such as `enabled` or `max_retries`. For checking how a settings file is built, `validate-settings.sh` is the relevant one of the two.